An organization deploying both Cowork and Claude Code under Claude Enterprise doesn't sort its members twice or rebuild permissions product by product. Whatever permission set (role) is attached to a named set of members carries across each of Claude's surfaces. This works because Claude Enterprise uses a single group structure spanning all the surfaces the contract covers, instead of a separate structure per surface.